**I've heard the copywriting skill in PaidSync.ai's Claude plugin draws on the account's own winning ads instead of starting from nothing. Is that accurate?**

It is, going by PaidSync.ai's description. The skill is called ad-copy-writer, and it is part of the Google Ads and Meta Ads Skills plugin in the Claude marketplace. The listing says its copy is "built from what already wins in the account and what people actually search." It both reviews ad copy and writes it, and the copy is meant to fit each platform's limits. The formats it handles include Google and Microsoft responsive search ads as well as Meta ads.